**Asking scientific databases questions in plain language**

A researcher can put a question to a scientific platform or database in ordinary language and get back an answer that cites its sources. This works in Claude for Life Sciences because Claude has a direct link to the platform that holds the data. Such links come in two forms: connectors built on the Model Context Protocol, abbreviated MCP, and desktop extensions.